An editor at a trade newsletter wants her research assistant to write shorter briefs, so she rewrites its instructions and then hesitates over which command makes the change take effect. In the Chat SDK × Claude Managed Agents quickstart (`managed-agents/chat-sdk` in the anthropics/claude-quickstarts repository), the agent's entire identity lives in one file, `setup/agent-config.ts`, which holds its name, model and system prompt.

After editing that file, she runs:

```bash
npm run update-agent
```

This pushes the edited config onto the existing agent as a new version. The command to avoid is `npm run setup`. It is one-time provisioning that creates the agent and its environment and prints their IDs, so re-running it would create a duplicate agent instead of updating the one she already uses.